# Worked example: a silent, self-updating Claude Desktop rollout on Windows

An administrator on an Enterprise plan needs Claude Desktop on the company's Windows laptops. Employees are standard users without admin rights, the install should need no interaction from them, and nobody wants to push each new release by hand. Central deployment is open to Team and Enterprise administrators, with MSIX packages that work through Microsoft Intune, SCCM, Group Policy, or PowerShell. This company runs Intune.

**Package.** Silent deployment calls for using the MSIX directly with the management tool, so she downloads `Claude.msix`.

**Delivery.** She avoids uploading it as a line-of-business (LOB) app. That path installs the per-user package in user context, which fails for her standard users, and Intune LOB cannot run the provisioning command. She wraps the command in a Win32 app instead:

```powershell
Add-AppxProvisionedPackage -Online -PackagePath "Claude.msix" -SkipLicense -Regions "all"
```

A PowerShell script wrapper, or pre-staging devices before anyone signs in, would also have worked.

**Updates.** By default Claude Desktop checks about every four hours and installs updates automatically, independent of the version Intune assigned. One party has to own versions, and the choice belongs before deployment. She gives the job to the app, so she leaves the `disableAutoUpdates` policy unset and deploys the MSIX only once.

**Detection.** Her custom detection script queries the installed package:

```powershell
Get-AppxPackage -Name Claude
```

It reports success when the version is equal to or higher than the provisioned one. When Claude Desktop later updates itself, Intune continues to show the app as Installed.